`$client->beta->agents->create()` is the required first step before any Claude Managed Agents session can be created in PHP. The method makes an agent, the object on which `model`, `system` and `tools` are set. A session needs an agent that already exists, so the order is always agent first and session second.

```php
// 1. Agent
$agent = $client->beta->agents->create(
    name: 'Coding Assistant',
    model: 'claude-opus-5-6',
);

// 2. Session
$session = $client->beta->sessions->create(
    agent: $agent->id,
    environmentID: $environment->id,
);
```